**Code review: a Claude Code style hook that checks the wrong directory**

The change under review adds a Claude Code hook whose command passes the directory to check as an argument:

```
${CLAUDE_PROJECT_DIR}/.claude/hooks/check-style.sh ${CLAUDE_PROJECT_DIR}
```

The author's description says the hook should check whatever files Claude is editing, including after someone asks Claude to "work in a worktree".

**Comment 1: the argument goes stale.** That request makes Claude create a git worktree, a separate working directory with its own branch, through the `EnterWorktree` tool. Claude Code does not move `${CLAUDE_PROJECT_DIR}` when this happens. The variable keeps pointing at the directory the session started in, so the script would be handed that directory rather than the worktree.

**Comment 2: the script path is fine.** For locating the script, the fixed value is useful, because the command keeps running the script from the starting directory. Keep this part:

```
${CLAUDE_PROJECT_DIR}/.claude/hooks/check-style.sh
```

**Comment 3: read `cwd` instead.** The `cwd` field in the hook's input JSON follows Claude. After entry it holds the worktree root, and it changes again when Claude runs `cd`. Don't hard-code one worktree path either, since Claude can switch straight to another worktree under `.claude/worktrees/` by calling `EnterWorktree` with the target path. The one it leaves remains on disk, untouched.

**Comment 4: testing with an outside path will prompt.** Entering a path outside the repository's `.claude/worktrees/` requires your approval, because the working directory, write access and project configuration such as `CLAUDE.md` and settings all move there. Neither an `EnterWorktree` permission rule nor "don't ask again" silences the prompt. Only `bypassPermissions` mode skips it.